**Do I have to write the JavaScript for a dynamic workflow myself, or how do I tell Claude what to build?**

Claude writes the orchestration script. Your prompt describes the harness you want, so much of it covers the shape of the work: the stages, one agent per item, what runs in parallel, where output must be structured, and what to return. The Claude Cookbook example, which triggers a Claude Code dynamic workflow from the Python Agent SDK, opens like this:

```text
Use a workflow to fact-check the draft investor update at investor_update.md against
the source documents in sources/.
Structure the workflow exactly like this:
```

Numbered stages follow: EXTRACT, VERIFY ("one agent per claim, running in parallel"), SKEPTIC and REPORT, the last ending with "Return this report as the workflow result." The example also lists `"Workflow"` in `allowed_tools`.